A travel-booking assistant runs on several servers behind a load balancer. When a customer returns and lands on a different machine, that machine has no record of the earlier conversation. The team has been pinning customers to one server.

The Python Agent SDK's `session_store` option in `ClaudeAgentOptions` removes that need. It takes a `SessionStore` and mirrors session transcripts to an external backend so that another host can resume them. The default is `None`.

```python
options = ClaudeAgentOptions(
    session_store=store,  # the team's SessionStore
    resume=session_id,
    load_timeout_ms=120000,
)
```

The related `load_timeout_ms` option is the per-call timeout, in milliseconds, for `session_store.load()` and `list_subkeys()` during resume materialization. Its default is `60000`. This team raised it because their backend is sometimes slow to answer.